Teams building on Amazon Bedrock, Claude Platform on AWS, Claude Models on Google Cloud (Anthropic managed) or the Claude API can all stream events from a Claude Managed Agents session and send events to it. On every one of those platforms the capability is a beta release. The header value that identifies this beta is `managed-agents-2026-04-01`.